**Restricting where Claude Tag operates**

Claude Tag, the version of the `@Claude` Slack app that gives a team one shared Claude identity, can be restricted by admins so that Claude operates only in specific Slack channels. A pilot is one situation where this limit is useful. Restricting channels concerns where Claude works. Who may hand Claude work in channels is governed by the admin's access restriction setting, which can narrow use to organization members.